**Q: I'm new to the Claude for Financial Advisors plugin. When the meeting prep reads my client emails, what is it actually looking for? Just unanswered questions?**

Unanswered questions are one of four things. The `/pre-meeting` skill in Anthropic's Claude for Financial Advisors plugin directs Claude to extract the following from correspondence with the household:

- Open requests or questions the client is waiting on.
- Commitments the advisor made, such as "I'll get you that Roth analysis".
- Life events that come up, including a job change, a new grandchild, a home purchase, health, or an inheritance.
- Tone or sentiment, meaning anything that suggests concern or dissatisfaction.